Sana is testing remote approvals. She sends a message, Claude's answer comes back, and yet no approval request ever appears for her to answer. Her Claude Code channel, an MCP server that pushes events into the session, uses permission relay, which forwards permission dialogs to the remote side. The session's mode can explain the silence. In auto mode, the classifier decides the call to the channel's `reply` tool instead of her, so no dialog opens and there is nothing to relay.

Once the session is open, she presses `Shift+Tab` until the status bar shows `⏸ manual mode on`. On the next message, Claude's call to `reply` opens the dialog in the terminal and the prompt goes out through the channel. Channels are a research preview feature, and Team and Enterprise organizations have to enable them explicitly.